**Q: I'm new to etoro Edge. If a trader runs into something broken there, how does it get reported, and does anyone follow up?**

Traders report bugs from inside etoro Edge itself. Edge is etoro's desktop platform for active traders, a customisable workspace that combines market monitoring, research, trading, and portfolio management. According to Anthropic's etoro case study, most fixes land within a day. The follow-up comes from the platform: when a fix goes live, Edge asks the trader whether it worked, and the case study says nearly all say yes. Three engineers and Claude carried Edge from May to its launch in July 2026.